**We already have code that downloads files from ordinary Managed Agents sessions. Does switching to outcomes mean writing a second downloader?**

Keep the one you have. Outcomes in Claude Managed Agents (beta) change how work is driven: a `user.define_outcome` event starts a loop in which a grader checks each iteration against your rubric. They don't add a separate channel for artifacts.

Deliverables travel through the same session-outputs mechanism as in other sessions. The agent writes to `/mnt/session/outputs/`, and once the session is idle you fetch through the Files API with `scope_id=session.id`. The same conditions apply too: `files.list` needs the `managed-agents-2026-04-01` header for `scope_id`, and self-hosted sandboxes have no `/mnt/session/outputs/` directory.